**I assumed that once one of my Claude dreams is archived, I can't fetch it by ID anymore. Is that right?**

That assumption is wrong. The Claude API's Get a Dream endpoint, `GET /v1/dreams/{dream_id}`, returns archived dreams as well as unarchived ones. A dream is an asynchronous job that reorganizes a memory store using past sessions, and archiving it doesn't stop you from retrieving it by its `drm_...` ID to check its status, output memory store and token usage. The example `BetaDream` response includes an `archived_at` timestamp field next to `created_at` and `ended_at`. Because the Dreams API is in research preview, this response shape may change without the deprecation period that applies to stable endpoints.